The `action` field on a `restriction` enforcement action names the next step for the end user behind a Claude API user profile. A restriction is a limit Anthropic has placed on how it serves that end user. When `action` is `verify`, the end user can clear the restriction now by passing an identity check. When it is `null`, the end user can do nothing at present to clear it, and that includes the period in which Anthropic reviews an identity check the end user submitted.